**How Anthropic's model transition strategies are meant to be used**

Anthropic's strategies for adapting to a Claude model transition include testing newer models early, enabling memory and past-chat search, using projects, and writing custom instructions. Not all of them will be applicable in every circumstance. In most cases, though, Anthropic expects that some combination of the strategies can help smooth the move between models, and it encourages users to experiment with these and other approaches to find what works best for them.